**Forwarding with `-e` isn't enough for the work secret**

Listing `-e ANTHROPIC_WORK_SECRET` in a `docker run` command has nothing to forward unless the launching script has set that variable first. In self-hosted Claude Managed Agents, this per-session credential is the `secret` field of the work-item JSON delivered on stdin, and it should stay out of logs:

```bash
ANTHROPIC_WORK_SECRET="$(jq -r '.secret // empty')"
export ANTHROPIC_WORK_SECRET
exec docker run --rm -e ANTHROPIC_SESSION_ID -e ANTHROPIC_WORK_ID -e ANTHROPIC_ENVIRONMENT_ID -e ANTHROPIC_BASE_URL -e ANTHROPIC_WORK_SECRET my-sdk-worker-image
```

These lines form the spawn script, run once for every claimed work item by `ant beta:worker poll --on-work`, which leaves that variable unset.